**Allowed AWS hosts**

**Allowed AWS hosts** is a field in Claude Tag's Connect an AWS role dialog. It lists the AWS service hosts that Claude needs to call with the connected IAM role, for example `s3.us-west-2.amazonaws.com`. Each entry has to end in `.amazonaws.com`. Pick entries with care, since AWS hosts serve every AWS account and not only yours. The list isn't fixed at connection time: open the connection's row on the **Claude's connectors** tab and use the **Edit connection** dialog to revise it.